**A host list that only ever grew**

Over a year, a beekeeping record app's agent gained access to weather feeds, a map service and two vendors the company no longer uses. Today its scripts call just the app's own API.

The guidance for cloud environments in Claude Managed Agents (beta) is least privilege: grant only the minimum network access the agent requires. In practice that means `limited` networking, the mode that restricts the sandbox to named hosts, with an explicit `allowed_hosts` list. For this agent, one entry is enough. In Python:

```python
environment = client.beta.environments.create(
    name="hive-records",
    config={
        "type": "cloud",
        "networking": {
            "type": "limited",
            "allowed_hosts": ["api.example.com"],
        },
    },
)
```

The allowed hosts should also be audited regularly, which is how leftovers such as the former vendors get found. Under `limited` networking this list governs the `web_search` and `web_fetch` tools as well.